A Session in Claude Managed Agents (beta) is a run that references an Agent, the persisted config holding the model, system prompt, tools, MCP servers and skills. Traffic on a session moves in both directions. Events stream out from the session to the developer's application, and the application sends user messages and tool results in. The Agent config has to exist first, since a Session is started by pointing at it.